The prerequisites for an async tools client in Claude Managed Agents make a short checklist: install the latest version of the SDK, have a credential that the SDK can find, and have an agent environment. A CLI sign-in counts as such a credential. Async tools let the client message an agent while a slow custom tool runs in the background, and they are part of the Managed Agents beta (header `managed-agents-2026-04-01`).